`FileMetadata` and `FileUploadParams` are Claude Files API types in the Anthropic C# SDK, and both belong to the namespace `Anthropic.Models.Files`. `FileUploadParams` describes an upload, and `FileMetadata` is what the upload returns. The operations that use them, such as `Upload`, are called on `client.Files`, which needs SDK 12.41.0 or later and no beta header.

```csharp
using System.IO;
using Anthropic;
using Anthropic.Core;
using Anthropic.Models.Files;

AnthropicClient client = new();

FileMetadata meta = await client.Files.Upload(new FileUploadParams
{
    File = new BinaryContent
    {
        Stream = File.OpenRead("slides.pdf"),
        FileName = "slides.pdf",
        ContentType = new("application/pdf"),
    },
});
```